ClassDojo, an education company that powers its AI teaching assistants with Claude, helps teachers in 90% of US elementary schools save hours each week, according to Anthropic's case study of the company. The study names three kinds of work where that time is saved: instructional content, behavior management and administrative work.